The head of a small legal team asks whether a memo produced by an AI plugin can go straight to the chief financial officer as the department's position on a deal.

According to the README of the Corporate Counsel Plugin (`corporate-legal`, in Anthropic's claude-for-legal repository), it cannot go out unreviewed. The README states: "Every output is a draft for attorney review — cited, flagged, and gated — not a legal conclusion." It then divides the labor. The plugin reads the documents, applies the user's playbook, finds the issues and drafts the memo. A lawyer reviews, verifies and decides. So the head of the team should treat the memo as a worked draft: an attorney reads it, checks what it cites and flags, and makes the legal call before anyone relies on it.